Kofi monitors surf conditions with a Python agent and wants Claude to look at the latest webcam still, which is published at a web address.

A Claude Agent SDK custom tool can deliver it as an image block. Image blocks have no URL field, so the `@tool` handler downloads the picture with `httpx.AsyncClient`, base64-encodes `response.content`, and decodes the result to an ASCII string. The required `mimeType` comes from the response's `content-type` header, with `image/png` as the fallback.

```python
import base64
import httpx
from claude_agent_sdk import tool


@tool("fetch_image", "Fetch an image from a URL and return it to Claude", {"url": str})
async def fetch_image(args):
    async with httpx.AsyncClient() as client:
        response = await client.get(args["url"])

    return {
        "content": [
            {
                "type": "image",
                "data": base64.b64encode(response.content).decode("ascii"),
                "mimeType": response.headers.get("content-type", "image/png"),
            }
        ]
    }
```

PNG, JPEG, GIF, and WebP stills arrive as visual input. Other types are saved to disk and reach Claude as a file path.